Before a codebase is changed for Claude Fable 5.2, a developer may want to see what would stop working. Claude can produce that list without editing any code when it is given this instruction through the `/claude-api` command:

```text
/claude-api list what breaks moving to claude-fable-5-2. Don’t edit code.
```

When the goal is to have Claude carry out the migration of an existing project, the same command takes a different instruction:

```text
/claude-api migrate this project to claude-fable-5-2
```